Making a credential store, filling it, rotating a token inside it and archiving it are four operations in Claude Managed Agents (beta), where the store is called a vault and holds MCP (Model Context Protocol) server credentials. The PHP SDK maps them to `create`, `credentials->create`, `credentials->update` and `archive`, in that order. All four are found under `$client->beta->vaults`. In this code, `$auth` and `$newAuth` are arrays of credential fields.

```php
$vault = $client->beta->vaults->create(
    displayName: 'Alice',
    metadata: ['external_user_id' => 'usr_abc123'],
);
$credential = $client->beta->vaults->credentials->create(
    vaultID: $vault->id,
    displayName: "Alice's Slack",
    auth: $auth,
);
$client->beta->vaults->credentials->update(
    $credential->id,
    vaultID: $vault->id,
    auth: $newAuth,
);
$client->beta->vaults->archive($vault->id);
```